**When the chatbot reports "Unexpected response type"**

An exception reading "An error occurred: Unexpected response type" in Anthropic's Python customer support example means that the code searched a Claude Messages API response for reply text and found none. The search walks the response's `content` list and takes the earliest suitable block:

```python
response_text = next(
    (block.text for block in follow_up_response.content if block.type == "text"),
    None,
)
if response_text is None:
    raise Exception("An error occurred: Unexpected response type")
```

The block it looks for has the `type` value `"text"`, and its `.text` attribute holds the reply.